**Worked example: two Mem requests and the note tools**

Consider a user who keeps notes in Mem, an AI notebook, and has connected it to Claude through its Claude Marketplace listing. The user starts with one of the example prompts that the listing offers:

"Search my notes for pricing strategy and validate our thinking with research."

This request relies on an ability the listing describes, searching the Mem notebook for context. Later in the week the user tries a second listed example:

"List all open tasks from this week's notes and add to my to-do list."

The third example prompt in the listing, "Create a note from this chat and add it to our GTM collection," shows another described ability, saving chats into new notes. Beyond searching and saving, the listing says a user can ask Claude to capture and recall ideas, edit and update living docs, and organize the AI workspace.

For work on notes, Mem's integration with Claude provides eight tools:

```
list_notes
create_note
search_notes
get_note
update_note
trash_note
restore_note
delete_note
```

Going by their names, search_notes matches the pricing request, list_notes matches a request about the week's notes, and create_note matches turning a chat into a note. The set includes both trash_note and delete_note as separate tools, alongside restore_note.